# Design note: keys for a Claude Enterprise sign-out tool across linked organizations

**Context.** A company runs three linked Claude Enterprise organizations and wants one internal tool that calls the beta Admin API endpoint `POST /v1/organizations/users/{user_id}/sign_out`.

**One key per organization.** The tool stores three Enterprise Admin API keys with the `write:members` scope, each created by that organization's primary owner. Two behaviors require this. A key created for a parent organization and not bound to one organization gets 401, the same status as a missing, invalid, or deleted key. Also, a request ends OAuth tokens only for the organization that sends it, so clearing a person's tokens in all three takes three requests, each with the matching key. The person's `id` is the same in every organization, so the tool looks it up once. OAuth tokens issued to the person's account instead of an organization can't be ended by any of these requests, and the tool's report says so.

**What a key can do.** A `write:members` key can sign out everyone except the organization's primary owner. Owners, `membership_admin` members, and members whose custom roles include the permission to manage owners are all reachable. Only the role in the key's organization counts, so the primary owner of one organization can be signed out through another where they hold a different role. Owners and the primary owner have the same reach through **Sign out everywhere** on the Members page.

**Key lifetime.** A key keeps working after its creator changes role or leaves, so staff changes don't break the tool.

**Throughput.** Sign-out has no rate limit of its own and draws on the limit that Admin API endpoints share. On a 429, the tool waits for the time given in the `retry-after` header.